**`updated_at`, pins, and waiting versions (Claude Enterprise Plugins API)**

`updated_at` on a plugin advances when the version served to members changes, when the plugin becomes pinned, and normally when a new version is stored. Pinning shows in `served_version_pinned`, which is `false` until then and `true` from then on. A waiting version, one that is stored but has not yet become the served version, is the exception: the timestamp moves once it is served, not necessarily at storage. Installation settings, shares, and a change to `content_scan` alone leave `updated_at` untouched.